The `Text` and `Box` elements of a Claude Code mod gained styling options in version 2.1.299 (October 14, 2026). `Text` received four additions: `size`, `weight`, `mono` and `tabular`. `Box` received named spacing steps running from `xs` to `xl`. The same release deprecated `bold`, with `weight` as its replacement.